**Which tools are allowed to report "still running" and send the real output later? I assumed all of them.**

Only custom tools that the request itself defines. In the Claude Messages API, that restriction covers both behaviors: setting `status: "running"` on a `tool_result`, and sending a `tool_result` that follows an earlier result of the same call. For any other tool, the API rejects the request with a 400 `invalid_request_error` before Claude is called. The message reads like this, with the path of the offending block at the front:

```text
messages.2.content.0: a `tool_result` can set `status: "running"`, or follow an earlier result of the same call, only when the call's tool is a custom tool that the request defines.
```

Confirm that the call belongs to a custom tool and that the failing request defines it.